**Only 20 course records come back**

An IT administrator at a manufacturer knows that hundreds of employees signed up for Claude Academy courses, but her script prints exactly 20 records. The Claude API's List Academy Enrollments endpoint returns results in pages, and the optional `limit` query parameter, the number of items per page, defaults to `20`. It ranges from `1` to `1000`.

To continue, she sets the optional `page` parameter to the `next_page` token from the previous response. That field is a string or null, so her loop repeats while it holds a token.

```bash
curl "https://api.anthropic.com/v1/organizations/academy/enrollments?limit=1000&page=$NEXT_PAGE" \
    -H 'anthropic-version: 2026-10-21' \
    -H "Authorization: Bearer $ANTHROPIC_API_KEY"
```

The first request omits `page`. The key is an Admin API key with the `read:academy` scope. Only Claude Enterprise organizations can call the endpoint; Claude Platform (Claude Console) organizations and those with HIPAA readiness enabled cannot.